**Bucket or directory for agent files?**

How your servers are hosted limits where file contents can go on self-hosted Claude Managed Agents. Servers on a single host may keep them in a directory, set with `backend: directory`. Otherwise, use a bucket in Amazon S3 (`s3`), Google Cloud Storage (`gcs`), or Azure Blob Storage (`azure`). Whichever you pick becomes the file store, and supplying it is how an operator enables the Files API, a preview feature that is disabled by default.